**Reaching the Claude API from a network that limits outgoing traffic**

If a firewall restricts what your machines can connect to, calls to the Claude API need rules allowing `160.79.104.0/23` and `153.61.224.0/22` over IPv4 and `2607:6bc0::/48` over IPv6. The same ranges serve Claude Console and claude.ai, Team and Enterprise plans included. Anthropic calls them its inbound IP addresses, since the traffic flows toward Anthropic. API requests through Claude Platform on AWS or Claude Models on Google Cloud (Anthropic managed) go elsewhere.